**Q: I added the `_sweep_extra_kwargs()` helper to tau2's `llm_agent.py` and wired it into `LLMAgent`. That's the only class to patch, yes? Pyright is also shouting at me.**

There are two more. The eval-audit-and-sweep skill from the Picking the Right Model workshop changes every `generate(...)` call in `src/tau2/agent/llm_agent.py`, covering `LLMAgent`, `LLMGTAgent` and `LLMSoloAgent`. Each call should pass the helper's thinking and effort settings:

```python
**{**self.llm_args, **_sweep_extra_kwargs()}
```

The easiest route is a `replace_all` on `**self.llm_args,\n        )`. The user-simulator and judge paths stay untouched because they live in different modules. As for Pyright, the file has ~15 pre-existing diagnostics, such as list-invariance between `APICompatibleMessage` and `Message` and Optional `actions` attribute access. They are unrelated to the patch and can be ignored.